**Q: We use Claude Platform on AWS. I assumed I could reuse my api.anthropic.com curl command with a bearer key to unpause a Managed Agents deployment. Is that right?**

The AWS request looks different. For the beta Unpause Deployment endpoint, Claude Platform on AWS uses a regional host and AWS SigV4 request signing with your AWS credentials:

```bash
curl https://aws-external-anthropic.$AWS_REGION.api.aws/v1/deployments/$DEPLOYMENT_ID/unpause \
    -X POST \
    -H 'anthropic-version: 2026-10-21' \
    -H 'anthropic-beta: managed-agents-2026-04-01' \
    --aws-sigv4 "aws:amz:$AWS_REGION:aws-external-anthropic" \
    --user "$AWS_ACCESS_KEY_ID:$AWS_SECRET_ACCESS_KEY" \
    -H "x-amz-security-token: $AWS_SESSION_TOKEN" \
    -H "anthropic-workspace-id: $ANTHROPIC_AWS_WORKSPACE_ID"
```

Your region appears twice, once in the hostname and once in the `--aws-sigv4` string. This example passes the session token in `x-amz-security-token` and names the workspace in the `anthropic-workspace-id` header. The version and beta headers match those of the direct Claude API example.